# Decision Guide: Getting Results Out of the Claude Code Base Action

A workflow step that runs `anthropics/claude-code-base-action`, the GitHub Action for running Claude Code, can hand its result to later steps by two routes. The choice depends on what those steps need.

**Later steps need typed fields.** For typed automation output, the action's README recommends passing `--json-schema` in `claude_args` (the input for extra Claude CLI arguments) and reading `steps.<id>.outputs.structured_output`. It prefers this route over parsing the full execution log.

**Later steps need free-form text, such as a markdown review.** The README's pull request review example reads the execution log, a JSON file whose path is in the `execution_file` output. The SDK writes that log as top-level events, each carrying a `type`. Assistant text sits one level down, in `message.content`, as blocks of type `text`.

The example's script searches in two passes, both from last event to first. The first pass looks for the final result event:

```js
for (let i = executionLog.length - 1; i >= 0; i--) {
  const entry = executionLog[i];
  if (entry?.type === 'result' && typeof entry.result === 'string') {
    review = entry.result;
    break;
  }
}
```

The second pass is the fallback for a log in which no result event was written. It stops at the latest `assistant` event containing text and joins that event's text blocks:

```js
review = entry.message.content
  .filter((block) => block?.type === 'text' && typeof block.text === 'string')
  .map((block) => block.text)
  .join('\n');
```

This script lives in an `actions/github-script@v7` step guarded by `steps.code-review.outputs.conclusion == 'success'`, where `code-review` is the `id` of the step that ran Claude Code. It loads the log from `steps.code-review.outputs.execution_file`, authenticates with `secrets.GITHUB_TOKEN`, and calls `github.rest.issues.createComment` to put the extracted review on the pull request.